Creating a project, provisioning its databases, deploying code, configuring environments and debugging problems in production make up the life of an app on Railway. A single comprehensive skill spanning that whole lifecycle is what the Claude plugin marketplace listing for the Railway plugin says it offers to Claude Code users.